**If I give a coding agent enough background on my codebase, that's all it needs to work well there, right?**

Background is only half of it. Anthropic's article "The path to an AI-native SDLC," about bringing AI into every stage of the software development lifecycle, names two things that agents need in order to read and check a codebase. One is context about the code. The other is a set of deterministic checks, with tests and lint rules as the examples, that show whether the agent's work is correct. The article adds that the approach to providing these should be picked to suit the type of codebase.